Full-text search over 16M+ life science patents, together with CPC/IPC classifications, patent families, assignees, inventors and chemical compounds, is what the Amass Connector listing in the Claude marketplace describes for its patent data. That data sits in one of the connector's collections, called Cores, named PatentCore, which carries a Preview label.